A rubric or a pairwise judge is the preferred way to grade an eval whose reference answers are a model's outputs. Either is a better choice there than reference similarity, because matching model-written references rewards imitating that model instead of being right. The alternative is to have a human verify a sample of the references first.